**Briefing: What If the Lookout Built This**

**What it is.** Lex from SigmaStudioz made this plugin, which appears in the Claude marketplace at claude.com/marketplace/plugins/what-if-the-lookout-built-this. One skill comes with it, and that skill is named `what-if-the-lookout-built-this`.

**How a review starts.** A user asks to have the Lookout take a look. The marketplace listing says that the plugin then gives a plain-verdict review, and it describes the plugin's job as spotting the early-warning signal before the damage lands.

**What the review says about building.** Two of the elements in the listing address how a first version gets made and delivered. One is the cheapest version that works, put together from what is already at hand. The other is the first release, which goes to one real person nearby.

**What the review says about timing and effort.** The listing describes a comparison between two harms: the harm that comes from shipping carelessly and the harm that comes from waiting. The review weighs one against the other. It also fits the work to the hours of one person.

**How the elements relate.** Several items in the listing are small in scale: the version is the cheapest that works, the first recipient is a single person, and the time available is one person's hours. The weighing of harms sits alongside these and treats both a careless release and a delayed one as possible sources of harm.